**The `execute_action` message**

`execute_action` is the client-to-server message that requests execution of an action in the email-agent demo of the `claude-agent-sdk-demos` repository. Under the demo's Actions Specification (v2), the frontend sends it when a user clicks an action button. Besides `type`, it has two fields: `instanceId`, the unique ID of the action instance the chat agent created, and `sessionId`, the session that instance belongs to.

```typescript
// client → server
{
  type: "execute_action",
  instanceId: "act_abc123",
  sessionId: "session_xyz"
}
```